**Q: I'm setting up a brand-new Slack channel for Claude Tag and want a thread session per message from day one. Why is it refused?**

The `thread` reply mode, which starts a session in a thread under each new top-level message from a workspace member, is never available in a channel in which Claude hasn't been used. That holds even when the same Claude Tag API request sets the channel up.

Two other kinds of channel never allow `thread`: a code channel, meaning one started from another channel (its parent), and a channel shared with another organization or across workspaces.

Outside those three cases, `thread` can still be unavailable to your organization. The Claude Tag API is in beta and open to Claude Enterprise organizations only.